A product engineer runs a batch of wall thicknesses on a bracket to find a lighter version. One of the thinnest settings breaks a feature when the model rebuilds, and he wonders whether to keep its weight in the comparison anyway.

Under the Claude for Manufacturing plugin's CAD adapter reference, he does not get a weight for it. The regeneration test in Fusion is the `healthState` of each timeline item. If any item is not healthy after a parameter change, that variant is a failed variant: it is recorded as failed and never measured. The connector has no read command for regeneration health, so the check runs as a `readOnly: true` script that prints its findings. This applies to the `design-space-explore` skill, which applies parameter sets to an existing model and creates variant documents, never touching the base.